**Q: My understanding is that commands Claude runs get less access than Claude Code itself under our launcher's `sandbox-exec` profile. Correct?**

No. With Claude Desktop on 3P on macOS, a corporate launcher's `sandbox-exec` profile grants the commands that Claude runs the same access that Claude Code has. Anything you allow for Claude Code is open to those commands too, including these three areas:

- They can read the certificate files, so a client certificate should belong to a single device or user.
- They can change the user's Claude Code settings in `~/.claude` and `~/.claude.json`.
- They can change files that other programs keep in the user's temporary folder.